**How the Qualified Health and UT System partnership began**

Qualified Health's partnership with the University of Texas System began when Dr. Peter McCaffrey was expanding his AI leadership role at the University of Texas Medical Branch (UTMB). According to Anthropic's case study, the institution needed a partner that could help it move fast and demonstrate real value, not just run interesting experiments. McCaffrey said it needed true examples of AI deployed in practice and bringing value to care.